AI Fluency for Scientists (beta), on Claude Academy, illustrates turn-taking between a scientist and an AI in five steps:

1. The scientist notices a gap or a surprising result.
2. The AI suggests possible explanations.
3. The scientist drops the weak ones and adds what only they know.
4. The AI argues against the scientist's favorite.
5. The scientist chooses the question worth pursuing.

These turns are examples, not data from Anthropic's report on how researchers use Claude.